Whenever a pull request merges, the build pipeline of a flight-simulator add-on should ask Claude to draft a changelog entry. No person sits at the build machine to log in, but the pipeline does have an identity provider.

For the Claude API, the authentication method follows the place where the code runs. Code in CI, or on a server that has an identity provider, uses Workload Identity Federation. The changelog job matches that description, whereas `ant auth login` is the method for a developer's own computer.

The job does not have to use a client SDK. Workload Identity Federation can also supply an access token for a direct HTTP request, which sends it in this header:

```http
Authorization: Bearer <token>
```

The token belongs in `Authorization` only, because `x-api-key` takes a Developer API key and never an access token.